**Surely sending every beta gives me the fullest user profile?**

*My wrapper for the Claude API adds all the betas I know about to each call. I figured more betas means more fields when I check a customer's Enterprise Frontier Safeguards (EFS) state.*

That assumption fails here. Some betas whose names start with `user-profiles-` leave out `programs`, the object that holds the EFS status at `programs.efs`. To read the status, retrieve the individual user profile without any beta that has that prefix.

One beta does need adding, for a different job. To confirm a mark, meaning the record that your platform found the customer eligible, retrieve the profile again with `platform-efs-attestation-2026-11-05` and read `policy_attestations`. Without that beta the field might be empty, so the response can't confirm a mark.